`Local sessions are not available.` on every Claude Compliance API local session call, including the list endpoint `GET /v1/compliance/apps/sessions/local`, calls for a later retry. Keep your queued session IDs and try again on the next scheduled run. If this 404 persists, contact your Anthropic representative and include the `request-id` response header.